Alex Devkar, SVP of Engineering and Analytics at Carvana, described in Anthropic's case study the multiplayer flows his company was building on Claude Tag, a Slack-based AI agent. He called the evolution "a more collaborative environment where product managers and engineers can move from identifying a bug or proposing an idea to developing and shipping a solution together." He added: "That work can begin in the tools where teams already collaborate, without every step requiring someone to open a code editor. That's the key in a multiplayer environment."